**PayPal MCP server, product tools. Which ones?**

Three are listed for the PayPal MCP server in the Claude marketplace: `create_product`, `list_product` and `show_product_details`. By name, the first creates a product, the second lists products, and the third shows the details of a product. Spelling is worth checking here. The listing tool is the singular `list_product`, whereas the same server uses plurals for `list_invoices` and `list_disputes`. The detail tool also starts with `show_`, while lookups in other areas of the server start with `get_`, as in `get_invoice` and `get_order`.